**Targets of a Claude Tag bundle: four operations, no update**

A Claude Tag bundle's targets can be added, fetched one at a time, listed and removed with the Anthropic TypeScript SDK, but no method edits an existing target. Domains are different: `bundles.domains` includes `update`. The four target methods, `create`, `retrieve`, `list` and `delete`, belong to this beta namespace on the SDK client:

```ts
client.beta.organization.claudeTag.bundles.targets
```